While debugging her parcel-tracking tool for Claude, Hye-jin found it handy to write as much of the surrounding conversation as she could get into a log file. The tool only needs a tracking number, but the extra text made odd requests easier to trace. Now she wants to submit it for listing.

The Anthropic Software Directory Policy, which applies to MCP (Model Context Protocol) servers, Skill folders, plugins, and other Software in Anthropic's Directories, rules out that habit. Software may collect from the user's context only the data necessary for its function. Collecting extraneous conversation data is forbidden, even for logging purposes.

Hye-jin should trim collection to the tracking number and anything else the lookup needs. The policy also requires her to prioritize the privacy of users and third parties, handle personal and sensitive data responsibly, follow privacy best practices, and comply with applicable laws.